Rarely, a Claude response reports that it stopped for tool use and yet holds nothing to run. A Go loop written by hand would then find no `anthropic.ToolUseBlock`, collect no results, and pass an empty slice to `anthropic.NewUserMessage`, producing a blank user turn for the next request. Leaving the loop at that point avoids the problem. With the Claude Go SDK, a length test on the results slice does it, placed ahead of the append:

```go
toolResults := []anthropic.ContentBlockParamUnion{}
// ... one result per tool call ...
if len(toolResults) == 0 {
    break
}
messages = append(messages, anthropic.NewUserMessage(toolResults...))
```